Subtitles for a cooking channel are translated by Claude Sonnet 4.6, and the developer turned the randomness down so that recurring phrases come out more consistently. While planning a move to Claude API version `2026-10-21`, she searches for the new option that gives the same steadiness.

No such option exists. Claude Sonnet 4.6 accepts non-default sampling values on `2023-06-01`, but `2026-10-21` answers any request containing `temperature`, `top_p`, or `top_k` with a 400 error. A request that lowered `temperature` for consistency loses that effect, and no other setting takes its place.

She has two choices for the translation request. She can stop sending the parameter and accept the default `temperature` of 1.0, or she can keep that request on `anthropic-version: 2023-06-01`, where the lowered value still applies.